Some sessions come through a Compliance API delete request unchanged because the API doesn't delete them, for example one that isn't a Claude Tag session. A session that was still starting calls for another attempt later, and an organization with HIPAA readiness enabled needs a Compliance Access Key restricted to that organization. The beta delete endpoint, available on the Enterprise plan with the API enabled, reports this refusal as a `409` with the error code `remote_session_not_deletable`.